**Q: I'd like to pause our customer-managed key and bucket setup for Claude on Google Cloud's Agent Platform. Disabling just flips a switch and remembers my per-region settings, right?**

Disabling does more than pause. In the Claude API beta endpoint Update Google-Managed Project Data Controls, sending `cmek` with `type: "disabled"` turns the customer-managed encryption key control off and removes every region's key. Sending `storage` with `type: "disabled"` turns the customer-owned storage control off and removes every region's bucket.

This body does both in one request:

```json
{
  "cmek": { "type": "disabled" },
  "storage": { "type": "disabled" }
}
```

To turn off just one of the two controls, send only that parameter. The control that you leave out stays as it is.